An explicit instruction not to write code yet keeps Claude Code focused on how a problem should be approached and which steps it requires. Paired with a request to think the problem through and produce a plan, that instruction stops the session from going directly to implementation. Together they make up step two of the recommended Claude Code workflow, telling Claude to plan a solution.